**How to audit a request's tools before pointing it at Claude Sonnet 5.5**

A request's tool setup can fail on a new model for different reasons. This audit takes them in turn for Claude Sonnet 5.5 (`claude-sonnet-5-5`), which launched on September 28, 2026.

**1. Ask the Models API about web search and code execution.**

```
GET /v1/models/claude-sonnet-5-5
```

Since October 6, 2026, the response to `GET /v1/models/{model_id}`, like the list at `GET /v1/models`, included `capabilities.server_tools`. It reported whether the model accepts the web search tool and the code execution tool.

**2. Read the nested field for code execution.** Acceptance of the code execution tool was reported at `capabilities.server_tools.code_execution`. Do not substitute the top-level `capabilities.code_execution`, which answered whether code can call your request's other tools.

**3. Search for the computer use tool version.** If the code sends `computer_20251124`, note the platform. Claude Sonnet 5.5 did not accept that earlier tool on the Claude API or on Claude Models on Google Cloud (Google managed), so code carried over from Claude Sonnet 5 could break there.

**4. Inspect `tool_choice`.** Forced tool use means the types `any` and `tool`. Both returned a 400 error on Claude Sonnet 5.5.

**5. Check the advisor model.** Where the request uses the advisor tool, look at which model serves as advisor. With Claude Sonnet 5.5, the tool rejected Claude Sonnet 5, Claude Opus 4.7, and Claude Opus 4.8.

Steps 1 and 2 are lookups that a script can repeat for any model ID. Steps 3 to 5 are searches through your own code.